`anthropic-java` and `anthropic-java-foundry` are the artifact IDs that a Maven build lists for Claude in Microsoft Foundry. Both use groupId `com.anthropic`, and Anthropic's documented Java example sets each to version 3.27.0. For Microsoft Entra ID authentication, the build also needs `com.azure:azure-identity` at the latest version on Maven Central.

```xml
<dependency>
    <groupId>com.anthropic</groupId>
    <artifactId>anthropic-java</artifactId>
    <version>3.27.0</version>
</dependency>
<dependency>
    <groupId>com.anthropic</groupId>
    <artifactId>anthropic-java-foundry</artifactId>
    <version>3.27.0</version>
</dependency>
```